**I'm new on a desk and keep hearing about an AI "morning brief." What goes into the one in Anthropic's investment firm guide, and when does it show up?**

In Anthropic's guide "The AI Investment Firm," the morning brief comes from a scheduled task that runs overnight. It gathers market updates that affect the book: news, broker commentary, pre-market moves, portfolio-company updates and model changes. Those items are then ranked by position size and move. The result is a one-page brief sent to whichever channel the team prefers, such as email, Slack or a dashboard, and all of this is done before the day starts. The guide presents it as one of the main ways portfolio managers and deal partners use Claude.